A screenwriting tool lets Claude Sonnet 5.5 reason at length about plot structure, then turns thinking off for quick line edits. Its developer expected input counts to shrink at that point, and she also worries that old reasoning left in the history might degrade later answers.

On the Claude API, Claude Sonnet 5.5 keeps thinking blocks, which hold the model's reasoning, from all earlier turns by default. Keeping them has no negative effect on model performance, and it allows prompt cache hits across the conversation. The cost is space, because kept blocks use more of the context window.

Turning thinking off doesn't necessarily remove them. Blocks from earlier turns can still stay in the context and be billed as input, which explains her counts. If she prefers to free that space, thinking block clearing changes the default for which blocks are kept.